# Questions and answers: when does a memory edit reach the store?

These answers cover Claude Managed Agents (beta on the Claude API) in self-hosted sandboxes, where your worker keeps a local copy of each attached memory store.

**The agent's `write` call succeeded. Is the memory saved in the store?**
Not yet. The `write` and `edit` tools, the same file tools used in the working directory, change the local file only. The worker uploads it at the next sync, which also brings changed memories from the store down to disk.

**Does a sync fire every 15 seconds?**
No. Fifteen seconds is the default minimum gap between syncs. The worker looks at the interval after each call to a sandbox tool such as `read`, `bash` or a custom tool, and syncs if enough time has passed. The call needn't involve memory.

**What happens when the session goes idle?**
An SDK worker, meaning `EnvironmentWorker` in Python, TypeScript or Go, uploads changed files right away. That step downloads nothing and deletes nothing. In the absence of tool calls, no further syncing occurs before the final sync.

**When is the final sync?**
It runs when the session ends or has been idle for the worker's idle limit, which defaults to 60 seconds. It may last up to 60 seconds, and any change not uploaded by then is lost. Afterward the worker removes the store directories that it created.

**How soon will another running session see the edit?**
The wait has no fixed length. The writing session has to sync and so does the reading session, and the reader's sync depends on its own tool calls.